Connectors are the required context for drafting investment memos with Claude. A connector gives Claude access to a financial data provider, so the memo is built on current data and nobody has to gather metrics manually from multiple sources. Tools from trusted financial partners are found by browsing the connector library in Claude's settings. The memo workflow uses capabilities available to Claude Enterprise customers, and financial data connectors may require an existing subscription or license with the underlying provider.